A law professor likes to read the contract before relying on any tool. His university has issued him a Claude login, and he has been searching for the terms that actually control how he may use it.

For a Claude for Education plan account, the governing document is the agreement between Anthropic and his university. The two parties to that agreement are Anthropic and the institution, and it governs the use of his account. To learn what it says, he should contact his Claude for Education administrator and ask for the details. Reading the Anthropic Consumer Terms of Service would not answer his question, because those terms do not apply to use of the Claude for Education plan where Anthropic acts as the data processor.